**After a merger we've ended up with Claude on Google managed, Anthropic managed and Foundry deployments, which is a bit of a mess! Which of them is the odd one out for persistent memory files?**

None of them is. Claude Models on Google Cloud (Google managed), Claude Models on Google Cloud (Anthropic managed) and Microsoft Foundry each list the memory tool as Available on the Messages API for all models. The memory tool is the feature you are describing: Claude stores what it learns in a directory of files and reads them back in later conversations. Because it is client-side, your application decides where those files are kept on all three platforms.